Claude Sonnet 4.5 is retired on Anthropic-operated platforms. That retirement doesn't determine the model's status on partner-operated platforms, which set their own retirement schedules. Anthropic's model deprecations information gives the retirement date for Claude Sonnet 4.5 and the recommended replacement. The model is one of the two with context awareness, the tracking of remaining context window; the other is Claude Haiku 4.5.